Release 3.0.0 or later of a Claude Enterprise MCP tunnel can be recognized on the tunnel's page in claude.ai, under **Organization settings > Tunnels**. The page has a **Connect tokens** section, and it shows neither a **Beta** badge nor a **Beta token**. When all three of those signs hold, the tunnel takes the normal path, which is the procedure for upgrading to a new release.